"What do I write in the row for the second server?" asks a trainee at a catering company. She is filling in a table of certificate details before one machine in the Claude setup is retired, and the second server never ran setup.

In a Claude Enterprise MCP tunnel on Docker Compose, the first host is the one set up first, and an added host uses that first host's server certificate and certificate authority (CA). So when you record CA fingerprints before removing an install, the added host's row gets each fingerprint of the first host whose certificate it uses. If the first host has two recorded fingerprints, both go in the row.

Those entries matter in the revocation step. Every CA recorded for a remaining added host must be left alone, because revoking it would make that host's requests fail immediately.